**Q: Does the customer's key have to go in the same call as the bucket when I enable Enterprise Frontier Safeguards on a linked workspace? Ours might be ready a bit later.**

Either timing works. When you turn on Enterprise Frontier Safeguards (EFS) in a linked workspace (one tied to a single customer's user profile) and the customer uses a key, you can attach the key in the Claude Admin API request that attaches the bucket, or in a later request.

If you go with the later request, keep the workspace idle in between. No request should pass through it, test requests included, until the key is attached.